The computer use tool is a Claude Platform feature that lets Claude work with a desktop environment autonomously. It supplies two kinds of ability: taking screenshots, so Claude can see what is on the display, and controlling the mouse and keyboard, so Claude can act on what it sees. Its toolset version is identified as `computer_toolset_20260801` in Claude API requests.